Twice in a row, the same handwritten-order transcription fails in a bakery's wholesale ordering system. The app asks Claude for JSON with structured outputs on the Claude API, and both responses end with `schema_enforcement_failed`, a stop reason available on models later than Claude 5.5 for output that doesn't match the schema. The current code loops a few more times and then drops the order.

After a second failure, the developer should compare the prompt with the schema and confirm that they ask for the same keys and values. A prompt requesting a pickup time while the schema requires a delivery date is the kind of disagreement to look for.

If the two agree, the order should be logged or sent to a person, not dropped. More resending might not help when the input lacks a value the schema requires, or describes a case the schema can't express.